Tomasz builds tooling for an architecture studio whose web floor-plan editor lets users grab a wall and move it. He wants the press and the release handled as separate steps so he can shape the drag himself.

The Claude Messages API's browser toolset offers `left_mouse_down` for the first half. With input type `BrowserLeftMouseDownInput`, it presses the left mouse button at a viewport coordinate and keeps holding it. The spot is given in `target`, which is a `BrowserCoordinateTarget`: a point in viewport pixels, with `x` measured from the left edge and `y` from the top edge.

```json
{
  "target": {"type": "coordinate", "x": 540, "y": 260}
}
```

The tool is meant to be paired with `left_mouse_up`, which lets the button go. Together the two calls perform a custom drag.